**Reusing an outside database after an uninstall**

An outside database is left alone when self-hosted Claude Managed Agents is uninstalled from Kubernetes, but the Secrets in the deleted namespaces are lost. Three things must be saved first if the database will be used again: its password, the encryption key, and whatever earlier keys are in `CMA_STORE__CREDENTIALS_ENCRYPTION_KEYS_RETIRING`. A server values file with `earlierNames: true` means looking under earlier Secret names. Otherwise, the values are in `cma-server-db` and `cma-server-keys`.